Read, save, correct, confirm, forget and track the work: these are the operations whose verbs are set out in the entry point to a Dazzer memory, the memory shared by a user and their team's AI tools. That entry point also deals with two habits, checking before an answer is given and saving whatever settles along with where it came from. In the Dazzer plugin from the Claude plugin marketplace, it is the skill named using-dazzer.